**When an EFS bucket calls for a new workspace**

Two situations call for creating a workspace with your customer-owned bucket chosen from the start, under the Enterprise Frontier Safeguards (EFS) beta. One is an Admin API attach that fails with a `message` saying the workspace can't move to your own storage. The other is Claude Console setup on Claude Platform on AWS, where affected organizations pick the bucket and the **Enterprise Frontier Safeguards** card as they create the workspace. Both involve the arrangement called Legacy Zero Data Retention (ZDR). A successful Admin API attach, by contrast, shifts an existing Legacy ZDR workspace onto EFS.